# Choosing a compaction trigger for Claude Haiku 5.5

Compaction at a token threshold is a Messages API feature that summarizes a conversation once its prompt reaches a trigger size. The trigger defaults to 150,000 tokens and cannot be set below 50,000. The choice carries extra weight on Claude Haiku 5.5, where prompts over 100,000 tokens are billed at long context prices.

Anthropic compared four settings on the Claude API. Each session had 45 requests, a 5,000-token system prompt and 10,000 tokens of filler per user turn. The sessions used no tools, adaptive thinking, the 5-minute cache, and `medium` effort, which is the Claude Haiku 5.5 default.

| Setting | Cost per session |
| --- | --- |
| No compaction | $0.729 USD |
| 150,000 (default) | $0.272 USD |
| 90,000 | $0.082 USD |
| 50,000 (minimum) | $0.075 USD |

**Leaving compaction off** was by far the most expensive option for a conversation that grew this long.

**Keeping the default** cut the bill but let the conversation grow past the price boundary before each compaction. A third of the replies (15 of 45) and each of the 3 summaries had prompts above 100,000 tokens.

**Choosing 90,000** kept every prompt under the boundary, and that accounts for most of its advantage. Measured from the request after the first compaction through the last compaction, a request cost $0.00181 USD, against $0.00605 USD at the default. Repriced entirely at the rates for prompts up to 100,000 tokens, the default would come to $0.00206 USD, leaving a saving of just 12%.

**Choosing 50,000** saved only $0.007 USD more per session than 90,000 did.

The summaries in this test ran 184 to 640 output tokens, and they were short because the conversation was filler text.